**Redaction and stripping in the self-hosted Agent Proxy**

Redacting or stripping a header keeps its value out of the checks that Claude Code's self-hosted Agent Proxy sends to Anthropic. A check is a description of a session's request, sent before the proxy forwards that request. Query values can be redacted too, but only on a best-effort basis. Two things fall outside redaction entirely: request paths, and the GitHub traffic that the proxy relays to Anthropic in sessions that use Anthropic-managed git.